The `.vcxproj` file of a C++/CLI wrapper for the Zoom SDK needs three settings in the configuration given by the Zoom plugin's guide "SDK Wrappers and GUI Integration" (Anthropic's knowledge-work-plugins repository). The configuration type is `DynamicLibrary`, the character set is `Unicode`, and `CLRSupport` is `true`, which is the switch that enables C++/CLI.

```xml
<PropertyGroup>
  <ConfigurationType>DynamicLibrary</ConfigurationType>
  <CLRSupport>true</CLRSupport>  <!-- Enable C++/CLI -->
  <CharacterSet>Unicode</CharacterSet>
</PropertyGroup>
```